In the Claude Managed Agents beta, an agent's tools, such as bash commands and file operations, normally execute in a container provisioned per session. If you want that execution inside your own VPC or infrastructure, you operate a worker yourself. Start it with `ant beta:worker poll` on the command line or `EnvironmentWorker.run()` in the SDK, and provide `ANTHROPIC_ENVIRONMENT_KEY`. The environment must be defined with `config:{type:"self_hosted"}`. This arrangement is known as a self-hosted sandbox.